**The project's chat has gone quiet**

When replies stop coming in a Cowork project's chat, you can give Claude a fresh conversation without having it redo finished work, since it can see the steps taken so far. This is for organizations running Claude Desktop with their own model provider and the project coordinator on. In the project's settings, go to **Advanced**, find **Restart Claude**, and select the **Restart** button beside it.